Rafael's plumbing company needs a dispatcher, and his draft ad closes with a long paragraph of steps: fill in a form, send a cover letter, then phone the office. He wants to know how the ending should look. The Job Post Structure Guide in the job-post-builder skill of Anthropic's Small Business plugin keeps it short. How to Apply is the seventh and last of its recommended sections, and the whole instruction reads: "One clear sentence. Link or email. No hoops." For Rafael, that means replacing the paragraph with a single sentence that points applicants to either an application link or an email address, and dropping the extra steps. The guide is the reference file that Claude is told to use for every job post it writes with this skill.